# Questions and Answers: The Files of plugin-dev's command-development Skill

**How is the skill's content arranged?**
The command-development skill, which guides the writing of Claude Code slash commands within the plugin-dev toolkit, uses progressive disclosure: a core file backed by references and examples. Claude loads those references and examples as needed, depending on the task.

**How large is each layer?**
SKILL.md runs to ~2,470 words and covers core concepts, common patterns and a plugin features overview. The detailed specifications in the references total ~13,500 words, and the complete working command examples total ~6,000 words.

**Which reference files exist?**
There are seven. From longest to shortest, they are interactive-commands.md (~2,500 words), testing-strategies.md and marketplace-considerations.md (~2,200 each), documentation-patterns.md (~2,000), plugin-features-reference.md (~1,800), advanced-workflows.md (~1,700) and frontmatter-reference.md (~1,200).

**Where is an example of a code review or Git command?**
Both kinds are in simple-commands.md. Its 10 complete examples span code review, testing, deployment, documentation generators, Git integration, and analysis and research commands.

**Where are examples written for plugins?**
The second example file, plugin-commands.md, has 10 plugin-specific examples. They range from simple plugin commands with scripts and multi-script workflows to template-based generation, configuration-driven deployment, agent and skill integration, multi-component workflows, validated input commands and environment-aware commands.

**Do both example files cover deployment?**
Yes. Deployment commands appear in simple-commands.md, and configuration-driven deployment appears in plugin-commands.md.